A weekly check for privacy policy drift, meaning places where practice has moved ahead of the written policy, has to be arranged by the user when working with Anthropic's privacy-legal plugin. No scheduled-tasks integration ships with the plugin, and scheduled execution needs one. The recommended approach is a recurring reminder in a tool the user already has, whether a calendar, a task manager or CI, to run `/privacy-legal:policy-monitor` once a week. This advice comes from the `policy-monitor` skill in the claude-for-legal repository on GitHub.